During code review at a ticketing platform, a reviewer spots a keyless-access rule for Claude API that matches only the `main` branch. The CI service is hosted, and thousands of other companies also have a `main` branch there.

The reviewer is right to object. In Workload Identity Federation, an issuer is the service that mints identity tokens, and a hosted CI service's issuer serves many customers. Each federation rule on such an issuer must name your own organization, project, or repository on that platform. A rule that omits this would accept tokens from all of that issuer's customers.

On certain shared issuers, such as GitHub Actions and GitLab.com, the Claude API rejects a rule of that kind. That check can't be relied on for other issuers. On GitHub Actions, the `repository_id` claim identifies the repository:

```hcl
claims = {
  repository_id = var.github_repository_id
}
```